Teams can work with Claude in either Microsoft's suite or Google's, and by Anthropic's account an organization running both will find the sidebar familiar. Excel, PowerPoint, Word and Outlook are served by Claude for Microsoft 365. The three Google apps, namely Docs, Sheets and Slides, are served by the beta add-on Claude for Google Workspace.